Create Service Account Workspace Member is a beta endpoint of the Claude API, called as `POST /v1/organizations/workspaces/{workspace_id}/service_accounts`. It adds a service account to the workspace named in the path and gives it the `workspace_role` supplied in the request body. The caller must authenticate with an OAuth access token that has the `org:admin` scope. Admin API keys are not accepted by this endpoint.